**As the admin for our Claude Code rollout, how do I stop skills from executing shell commands when they load?**

Set this in Claude Code settings:

```json
{
  "disableSkillShellExecution": true
}
```

It turns off dynamic context injection, the `` !`<command>` `` feature that runs shell commands before skill content is sent to Claude. Each command is replaced with `[shell command execution disabled by policy]` instead of being run.

The setting covers skills and custom commands from user, project, plugin, synced or additional-directory sources. Bundled skills, which ship with Claude Code, and managed skills are not affected. Since you're applying it for a whole organization, put it in managed settings, where it is most useful because users cannot override it.